**Metrics for cache hits**

*We want a dashboard showing whether our Claude prompt caching pays off. I was going to infer hits from response times in our C# logging middleware. Is there a less fuzzy signal?*

Yes, the response reports it, so timing guesses are unnecessary. In the Claude C# SDK, the `Usage` object on the response has two properties for verifying prompt cache hits: `CacheCreationInputTokens` for cache creation and `CacheReadInputTokens` for cache reads. Log both for each call:

```csharp
Console.WriteLine($"created: {response.Usage.CacheCreationInputTokens}");
Console.WriteLine($"read: {response.Usage.CacheReadInputTokens}");
```

The read figure is the one that shows hits. Plot the two side by side for requests that carry a `CacheControl` marker such as `new CacheControlEphemeral()`.